Some files listed for a Claude Managed Agents session (beta) cannot be fetched: requesting one marked `Downloadable: false` ends in a 400. Go code therefore tests that field first and fetches only the others, reading the response body fully and then closing it. In the Anthropic Go SDK, the list comes from `client.Beta.Files`, but the fetch drops `Beta` and is written `client.Files.Download`.

```go
// f is a file returned by client.Beta.Files.ListAutoPaging
if f.Downloadable {
    resp, err := client.Files.Download(ctx, f.ID, anthropic.FileDownloadParams{})
    if err != nil {
        panic(err)
    }
    content, err := io.ReadAll(resp.Body)
    resp.Body.Close()
    if err != nil {
        panic(err)
    }
    fmt.Printf("%s: %d bytes\n", f.ID, len(content))
}
```